**The `Setup` hook event**

`Setup` is a hook event introduced in Claude Code 2.1.10 for repository setup and maintenance operations. Three CLI flags can trigger it: `--init`, `--init-only` and `--maintenance`. Any one of these flags serves as a trigger for the event.

```text
--init
--init-only
--maintenance
```